**Looking up a dream after it has been archived**

Someone who still has the `drm_...` ID of an archived dream can retrieve it from the Claude API to check its status, output memory store or token usage. Dreams are the asynchronous memory-store reorganization jobs of the research-preview Dreams API. The ordinary retrieval call covers this case, because archived dreams are returned too by `GET /v1/dreams/{dream_id}`, the Get a Dream endpoint.